Seven SDK languages share three spellings for one task: downloading a file that Claude produced with the code execution tool and that now lives in the Files API. The differences are capitalization and one pair of parentheses, so a line copied between languages may need adjusting:

| SDK languages | Method |
| --- | --- |
| C#, Go | `client.Files.Download()` |
| Java, Rust | `client.files().download()` |
| Python, TypeScript, Ruby | `client.files.download()` |